**Org toggle, role, personal setting: which one wins?**

*There seem to be several places to switch a feature on or off in Claude Enterprise. How do conflicts resolve?*

The most restrictive level wins. Feature access on a Claude Enterprise plan with custom roles passes through a four-level precedence chain:

1. Platform-level overrides, which Anthropic may apply as part of your contract.
2. The organization-level setting, toggled by an Owner or Primary Owner.
3. Custom role permissions, for members whose role is "Custom."
4. The user-level setting, in the member's own settings.

This chain covers capabilities such as chat or web search. Admin permissions granted by a custom role aren't gated by an organization toggle or a member's own settings.